A product manager for a code-migration tool asks whether nudging the agent to speak up during long silences is worth building, and whether it will raise the bill. The developer wants evidence before committing time.

Anthropic has measured this pattern on the Claude API. The pattern, in beta, counts tool-calling steps that show the user nothing and then sends a turn-scoped system message, an instruction lasting until the next user message, asking Claude to say what it's doing. In Anthropic's testing on Claude Opus 5.5, the reminder roughly halved the share of coding tasks with a long silent stretch. Cost didn't change measurably.

The result was measured on that model and on coding tasks. To try it, send the betas `thinking-display-updates-2026-08-18` and `mid-conversation-system-clear-at-2026-08-21`, set `thinking={"type": "adaptive", "display": "updates"}` in Python, and append the reminder after the tool results with `"clear_at": "next_user_message"`.